**Getting rate limit reports from Claude Platform**

*Can I pull rate limit info for my org by API? Per workspace too?*

Yes to both. The Rate Limits API on Claude Platform provides rate limit report endpoints at two levels, one for the organization and one for workspaces. These endpoints come with filters, so you can narrow a report to what you need. The Rate Limits API belongs to the organization management area, alongside the Admin API. Don't confuse it with the general Rate Limits page on platform.claude.com, which gives current rate limits by tier and model. When the question is a report for your own organization or one of its workspaces, the Rate Limits API is the feature to use.